# Worked Example: Extending a Zoom RTMS App from Meetings to Webinars

Suppose a developer has a Zoom Marketplace General App that already handles RTMS (Zoom's WebSocket stream, announced by webhook events) for meetings, and now wants it to cover webinars. The RTMS webhooks reference in the partner-built Zoom plugin (anthropics/knowledge-work-plugins) gives what is needed.

**Starting point.** The app subscribes to `meeting.rtms_started` and `meeting.rtms_stopped`. It holds the four required meeting scopes, added through Features → Scopes → Add Scopes with a search for "rtms": `meeting:read:meeting_audio` for audio, `meeting:read:meeting_video` for video, `meeting:read:meeting_transcript` for transcripts and `meeting:read:meeting_chat` for chat messages.

**Events.** Zoom Webinars also uses a General App, so the app type stays the same. Because the app now uses webinars, the developer selects `webinar.rtms_started` and `webinar.rtms_stopped` alongside the two meeting events.

**Scopes.** Four webinar scopes are added on top of the meeting scopes, which remain in place:

- `webinar:read:webinar_audio` for webinar audio
- `webinar:read:webinar_video` for webinar video
- `webinar:read:webinar_transcript` for webinar transcripts
- `webinar:read:webinar_chat` for webinar chat messages

The app ends up with eight scopes and four subscribed events.

**Payload.** The event prefix changes to `webinar.`, but the identifier does not. Webinar payloads use `meeting_uuid`, not `webinar_uuid`:

```json
{
  "event": "webinar.rtms_started",
  "payload": {
    "account_id": "account_id",
    "object": {
      "meeting_id": "meeting_id",
      "meeting_uuid": "meeting_uuid",
      "host_id": "host_user_id",
      "rtms_stream_id": "stream_id",
      "server_urls": "wss://rtms-sjc1.zoom.us/...",
      "signature": "auth_signature"
    }
  }
}
```

Code that reads `meeting_uuid` for meetings reads the same field here.